**Q: When the Claude Security plugin for Claude Code turns findings into fixes, what does that step actually produce?**

The fix job's output has two halves. The first is a working record called `patches.json`, which the Security Lead agent writes by hand. It says, for each selected finding, what was decided and why. The second half is the set of products the user receives, such as the patch files and their notes. A script named `patch_artifacts.py` renders those products from two inputs: the `patches.json` record and the raw diffs that git wrote. So the Security Lead authors the record, git supplies the diffs, and the script combines them into the finished files.